Uppercase letters, underscores, spaces and dots cannot appear in the label given to a Workload Identity Federation issuer, rule or service account on Claude Platform. An empty label is also invalid, and so is one longer than 255 characters. What remains allowed is any string of 1 to 255 lowercase letters, digits and hyphens. Anthropic enforces this on the `name` field with the pattern `^[a-z0-9-]+$`.